`INC-2034.md` is a file in the `test-fixtures/corpus/threads/` directory of the anthropics/oncall-kit GitHub repository. It is one of the fictional incident threads that the On-Call Kit includes as test fixtures, and its heading says so directly:

```
# INC-2034 — 2026-06-30 (FICTIONAL — test fixture)
```

The thread opens with alerts-bot reporting at 22:52 that `runner-capacity` is firing. A responder named Priya Shah picks up the alert, checks `runner.available` by pool and the autoscaler logs, and traces the root cause to an autoscaler stuck on cloud API errors. She restarts the autoscaler and resolves the incident at the +26m mark, once metrics return to baseline.